The deadlines list in the memo template of subpoena-triage, a skill in Anthropic's claude-for-legal litigation-legal plugin, holds four dates taken from the rule research the skill performs in Step 0. They are the response deadline, the objection deadline with its rule and pinpoint cite, a meet-and-confer date that typically falls before the objection deadline, and the production date. The first three are tagged `[SME VERIFY]`, meaning the rule, variant and computation must be confirmed for this forum and subpoena type, since state variants and local rules differ.